**Choosing who defines the company's look for Claude**

Tomasz leads operations at a software company on a Team plan. He planned to ask one marketing designer to teach Claude Design how the company's work should look. Then a product manager pointed out that the marketing designer knows the logo and colors well but has never worked on the app's forms, tables, or navigation.

What Tomasz is arranging is the organization's design system, which keeps Claude Design projects true to the brand, typography, color palette, and component patterns. For best results, Anthropic recommends pulling in designers from both brand design and product design. Together they can ensure that the design system covers both brand identity and product UI patterns. Tomasz should pair the marketing designer with someone from the product design team before the setup begins.